**Choosing a Zoom report endpoint: a decision guide**

"Usage Reporting & Analytics" is a use case in the general skill of the partner-built Zoom plugin, found in Anthropic's knowledge-work-plugins repository on GitHub. It names zoom-rest-api as its primary skill and covers tracking meeting usage and participant statistics with Zoom's reporting APIs, for billing, compliance or business intelligence analytics. It lists four report types: daily usage, meeting details, webinar reports and billing reports.

**If the question is how many meetings ran each day and how many minutes were used,** the daily usage report answers it.

**If the question concerns one person's meetings over a period,** call `GET https://api.zoom.us/v2/report/users/{userId}/meetings`. The plugin's sample supplies `from` and `to` dates with `page_size: 300` and takes the `meetings` array from the response.

**If the question is who joined a meeting and when,** that falls under meeting details, which cover the participant list and join and leave times. Call `GET https://api.zoom.us/v2/report/meetings/{meetingId}/participants` with the meeting ID or the meeting UUID. Check a UUID for `/` or `//` first, because such a value must be double-encoded, as in `encodeURIComponent(encodeURIComponent(meetingId))`.

**If the event was a webinar,** the attendee, Q&A and poll data come from paths under `https://api.zoom.us/v2/report/webinars/{webinarId}/`. The `participants` path returns panelists and attendees in `participants`, the `absentees` path is read from `registrants`, and the `qa` and `polls` paths are both read from `questions`. The sample requests all four at once through `Promise.all`.

**If the figures are for billing,** the guide describes billing reports as usage for billing purposes.